A developer who knows Claude's HTTP API and moves to Go may look for the equivalent of `POST /v1/messages/batches`, the endpoint that runs Messages API requests asynchronously. The path segments hint at the answer: messages, then batches. In the Anthropic Go SDK, that endpoint belongs to the Message Batches API and is reached as `client.Messages.Batches`, with methods such as `New` and `Get`.

```go
batch, err = client.Messages.Batches.Get(ctx, batch.ID, anthropic.MessageBatchGetParams{})
```